The key and bucket that you hold set the limit on where a single user profile can be used under Enterprise Frontier Safeguards (EFS) on Claude Platform. Pairing the profile with any other key or bucket is outside the rule. This restriction belongs to the whole-application user profile, which is available when you hold that key and bucket and your answer about end users is No.